**Is there a talk on claude.com about going from manager back to engineer? When is it, and is it Anthropic's official take?**

Yes, the claude.com site listed a webinar titled "Back to Individual Contributor (IC)", scheduled for December 17, 2026, from 5:00 to 6:00 PM PT. An individual contributor, or IC, is an engineer who does not manage a team. The webinar is part of the Guest Lecture Series on Engineering Leadership. It is not Anthropic's official position: the listing states that "The speaker's views are their own and don't represent Anthropic." The featured speaker is Ryan Law of Grab.